**How do I flatten a conversation so each async tool call has just one normal result?**

Some Claude Messages API error fixes require this. Work in order:

1. End each running call: wait for its final result or end the call yourself.
2. In `messages`, replace the call's first result with one final result holding the output that Claude should keep. Omit text saying the call is running.
3. Delete the call's late results and drop any `user` message left empty. If `messages` now end with Claude's response, add a `user` message after it.

If a fix names one call, change only that call. On a message thread, edit your own copy and replay the conversation in a new create request. The edits invalidate the prompt cache from the first edited message on and can fail the prefix check for thinking blocks.